Students ask a university's course-planning bot about prerequisites, and the registrar wants answers drawn only from the catalog folder of the school's site. The developer puts `example.com/catalog` in the permitted list for both searching and page reading.

On Claude Managed Agents the two web tools treat that entry differently. `web_fetch`, which reads a URL, accepts no path in its domain entries, so the config is rejected with a 400 `invalid_request_error`. `web_search` does accept a path suffix, provided it has no spaces and none of `?`, `#`, `$`, `,`, `|`, `^` or `!`.

```json
{
  "type": "agent_toolset_20260401",
  "configs": [
    { "type": "web_search", "name": "web_search", "enabled": true, "allowed_domains": ["example.com/catalog"] },
    { "type": "web_fetch", "name": "web_fetch", "enabled": true, "allowed_domains": ["example.com"] }
  ]
}
```

This version is valid. The search provider matches a path as a URL pattern, however, so plain hostnames are the preferred form for `web_search` too.